The values `claude-opus-5-6`, `batch` and `0-200k` identify a model, a service tier and a context window range in a Claude API usage query. To filter on all three, a Claude Console organization adds this to its request to `/v1/organizations/usage_report/messages` in the legacy Usage and Cost API:

```text
models[]=claude-opus-5-6&service_tiers[]=batch&context_window[]=0-200k
```

Watch the spelling of the parameter names. Two are plural, `models[]` and `service_tiers[]`, but the third has no trailing "s": `context_window[]`.